A developer evaluating a Claude-powered code review bot has graded results whose `grade` keys name what was scored, such as `found_bug` and `tone`. He never wrote out a list of metrics, and some results carry a key that others lack. He expects to have to gather the names by hand before he can see a report.

The built-in adapter in the hillclimb eval report tooling handles this case. The adapter reads the run directory and produces the state behind `report.html`. When `_state.json` omits `metrics`, it infers them from the union of the `grade` keys, so `found_bug` and `tone` both become metrics even if only some results include each.

To define the metrics himself, he can write `metrics` into `.claude/hillclimb/<flow>/_state.json`, and the built-in adapter passes them through.